**Terraform-managed EFS bucket. How do I drop Anthropic's roles without touching the data?**

For a customer-owned Amazon S3 bucket under Enterprise Frontier Safeguards (EFS, in beta), remove only the bucket's roles and their policies, as the final step of retiring it. Go to the folder that holds the bucket's Terraform file and run the removal command given in that file's header, supplying the region and the values you used at setup.

Terraform will print warnings about `-target`, and those are expected. Before you type `yes`, read the plan and confirm that each listed resource is an `aws_iam_role` or an `aws_iam_role_policy`. Be aware that a later apply creates the roles again.